**Detecting a cut-off reply while streaming with Python**

*First week with the Anthropic Python SDK. I'd like to warn users when a streamed Claude reply hits the token limit. What does that code look like?*

Open the stream in a `with` block, iterate over its events, and look only at those of type `message_delta`, the one event that provides the stop reason. Guard the read with `if stop_reason:` so that you act only on a real value.

```python
client = anthropic.Anthropic()

with client.messages.stream(
    model="claude-opus-5-6",
    max_tokens=1024,
    messages=[{"role": "user", "content": "Explain how tides work."}],
) as stream:
    for event in stream:
        if event.type == "message_delta":
            stop_reason = event.delta.stop_reason
            if stop_reason:
                print(f"Stream ended with: {stop_reason}")
```

A value of `max_tokens` means that the reply reached your limit, and `model_context_window_exceeded` means that it filled the context window. Show your warning for either.